The allowlist limits of a Claude organization's IP allowlist can make a removal permanent: a removed range that is over those limits can't be added back. With the beta IP allowlist Admin API, a removal happens whenever a range is left out of `ip_ranges` in `POST /v1/organizations/ip_allowlist`, because every write replaces the entire list.